**report.sections**

`sections` is a list within the `report` field of `project.json` in Anthropic's Clinical Trial Forecast skill. The `forecast_scope.md` prompt calls for 4-7 analytical sections, each with an `id` in snake_case, a `title` and a `question`. They are the questions on which the simulation model's parameters rest, written so that the research loop can fill them. Claude adapts them to the trial being forecast and adds none that the model would not use.